The Content Mapping Reference, a file in the pitch-deck skill of the Pitch Agent plugin in Anthropic's financial-services repository, limits the authority of its own guidance on slide types such as competitive landscape, financial summary and transaction comparables slides. It says, "This guidance describes common patterns, not requirements." The file closes by stating its aim in one line: "The goal is to populate the template as designed, not to redesign it."